# Code review: advisor settings on a Claude Managed Agents agent

A pull request enables the beta advisor on a Claude Managed Agents agent. An advisor is a higher-intelligence model that gives strategic guidance while a task is in progress. The author added this JSON entry to the agent's `multiagent` block:

```json
"advisor": {"type": "enabled", "model": "claude-opus-5-6", "max_uses": 3}
```

**Placement: approved.** Managed Agents configures the advisor on the agent, inside `multiagent`, and not through a tool definition. The session's primary thread can then consult the model mid-turn.

**Options: change requested.** Remove `max_uses`. It belongs to the Messages API advisor tool, `advisor_20260301`, along with `max_tokens` and caching options. The Managed Agents setting takes none of `max_uses`, `max_tokens` or `caching`.

**Model: verify before merging.** Claude Opus 5.6 is a Covered Model, one of the models that require 30-day data retention unless the organization qualifies to use them with zero data retention. When a Covered Model advises and the organization or workspace falls short of that requirement, the request fails. If the requirement can't be met, switch to Claude Opus 5.5, which is not a Covered Model and can advise every executor that Claude Opus 5.6 can. The entry would then read:

```json
"advisor": {"type": "enabled", "model": "claude-opus-5-5"}
```

**Consuming advice: a note for the follow-up.** The pull request description says that the client will parse `advisor_tool_result` blocks. Those blocks are how the Messages API returns advice in its response. A Managed Agents client should read the session's event stream, where advice arrives as thread events.